**7, 14 and 30 days: common demand-letter deadlines**

Seven days for a cease-and-desist, 14 days for a payment demand and 30 days for cure are described as common periods for a counterparty to respond to a demand letter. They are reference points only, since a contract or protocol may fix the period itself. The figures appear in the posture questions that Claude puts to the user under the `demand-draft` skill, which belongs to the litigation-legal plugin in Anthropic's claude-for-legal repository and treats the response window as a matter-level decision.